**Are 31, 168 and 1,440 what I get automatically from Claude's usage report?**

*A coworker gave me those numbers, so I've been treating them as the normal size of a response.*

Those are the maximums. The defaults on `/v1/organizations/usage_report/messages` are smaller: 7 buckets at `1d` granularity (maximum 31), 24 buckets at `1h` (maximum 168), and 60 buckets at `1m` (maximum 1,440). A bucket is one fixed time interval of aggregated usage, so the defaults amount to a week of days, a day of hours, and an hour of minutes.

The endpoint is paginated: when a response has `has_more` set to `true`, send its `next_page` value as the `page` parameter in the next request. All of this describes the legacy Usage and Cost API for Claude Console organizations; the beta Usage and Cost Analytics API is the choice for new integrations.